**Comparison: Collaborating Versus Handing Off**

Anthropic's guide "Building Effective AI Agents" uses two hypothetical deployments to show different ways of organizing several agents. One is collaborative, with agents working peer to peer. The other is a sequential workflow, in which agents follow a predetermined path.

| | Competitive intelligence (collaborative) | Data science insights (sequential) |
|---|---|---|
| Who deploys it | A strategic consulting firm | A company automating analysis requests |
| Agents | Pricing, product, marketing, financial, social media and strategic intelligence agents, plus a report agent | Scoping, data engineering and analysis agents |
| How work is divided | Agents split monitoring duties to avoid duplication | The scoping agent classifies and routes the request, and later agents build on earlier output |
| How information moves | Findings are shared in real time | Prepared datasets pass from data engineering to analysis |
| How results are checked | Agents cross-reference discoveries to spot contradictions | Results are automatically validated and approved or queued for a senior data scientist |

In the collaborative case, the agents synthesize insights together before the report agent writes the competitive landscape analysis. In the sequential case, the analysis agent either runs the analysis or flags a complex request for a human data scientist with a detailed handoff package.

When agents need to collaborate rather than hand off work, the guide advises against a sequential workflow. It gives the same advice when the workflow requires backtracking or iteration, and when a process has only a few stages that a single agent can accomplish effectively. One collaborative pattern the guide describes is group chat orchestration, where multiple agents join a shared conversation thread and discuss their way to solving problems, making decisions or validating work.